**`fingerprint`: the full SHA-256 of a transparency log key**

`fingerprint` is the SHA-256 of a key's DER `SubjectPublicKeyInfo`, written as 64 lowercase hex digits, in the key set of the Access Transparency transparency log (Compliance API, beta). Its first 4 bytes are the `key_hash`, which selects a key for a checkpoint signature line and is not an identity. The short value follows the ECDSA note-verifier rule of hashing only key bytes, so the log's origin has no effect on it. The base signed-note format's key ID for Ed25519 keys works differently: it depends on the name.